Two containers on your side of the network, Anthropic's routing proxy and Cloudflare's cloudflared connector, are what attach you to an MCP tunnel on Claude Platform, a feature in research preview. Running copies of the pair on several hosts adds availability, but the pair serves one tunnel only. A setup component joins them in the programmatic access mode to provision credentials. Together the two containers are the tunnel stack, also called the stack, the MCP tunnel stack, the tunnel deployment or your deployment.